**What goes into history before asking Claude to continue?**

Your Python code has just run the tool that Claude asked for, and the next Claude API request needs to show both the call and its outcome. History therefore grows by two entries, in a fixed order. The whole content of the last response goes in under the `assistant` role, including its `tool_use` request. The output follows under the `user` role, serialized with `json.dumps` and tagged with the request's `id`. That tagged output is the `tool_result` block, and a user message may hold several of them.

```python
block = {"type": "tool_result", "tool_use_id": tool_use.id, "content": json.dumps(result)}

messages.append({"role": "assistant", "content": response.content})
messages.append({"role": "user", "content": [block]})
```